**I came across something called Qodo in the Claude plugin marketplace. What is it for?**

Qodo is a plugin that brings three things from Qodo into a coding agent: codebase intelligence, coding standards, and code review. Its listing in the Claude plugin marketplace says that it brings shift-left code review directly into the Claude Code workflow. In practice, the plugin works through two skills. The qodo-get-rules skill fetches the coding rules relevant to a task, and the qodo-pr-resolver skill pulls in Qodo's review comments on a pull request so that the issues can be fixed. Both draw on Qodo's AI-powered code quality platform.